**Can a single session-level connection give me live text from all the subagents in Claude Managed Agents?**

A subagent's previews appear on that subagent's own thread stream, so that is the stream to read. Previews are the beta `event_start` and `event_delta` events that show text while the model is generating it. Claude Managed Agents has two stream endpoints, and both take the `event_deltas[]` parameter:

```text
GET /v1/sessions/{session_id}/events/stream
GET /v1/sessions/{session_id}/threads/{thread_id}/stream
```

For a subagent, open the second endpoint with its thread ID and opt in there:

```text
GET /v1/sessions/{session_id}/threads/{thread_id}/stream?event_deltas%5B%5D=agent.message
```

Because previews are enabled per connection, passing the parameter on the session-level stream does not switch them on for a thread stream. Each connection carries its own opt-in.